An art teacher notices that his students, told to improve a drawing, reach for one more shape. He uses Claude to make classroom posters and is curious whether it has any rule for that same moment.

It does when working under the canvas-design skill, part of Anthropic's anthropics/skills repository on GitHub. The skill guides Claude in creating visual art as .png or .pdf files, and its "FINAL STEP" is a second pass over the code to polish the piece. If Claude's instinct during this refinement is to call a new function or draw a new shape, the instruction is to STOP and instead ask:

"How can I make what's already here more of a piece of art?"

The question fits the purpose of the pass, which is to avoid adding more graphics and to make the existing work extremely crisp and cohesive.